**Q: npm scripts for the assistant-ui Managed Agents quickstart?**

The assistant-ui × Claude Managed Agents quickstart (`managed-agents/assistant-ui` in anthropics/claude-quickstarts) lists four:

- `npm run dev` serves the app on http://localhost:3000 and binds localhost only.
- `npm run typecheck` runs `tsc --noEmit`.
- `npm run lint` runs eslint, which ignores the copy-in `components/` on purpose.
- `npm test` runs the golden-turn test for the reducer, the module at `lib/managed-agents/reducer.ts` that folds a session's event log into chat messages.

The project asks you to run `npm test` whenever the event mapping changes.